**Annotated environment file: a container with a Java service and the `ant` CLI**

This container previously called the Claude API and now targets Claude Models on Google Cloud (Anthropic managed). It holds a Java service built on the SDK and a maintenance script that runs `ant`. The cleaned file, with placeholder values, is short:

```bash
GOOGLE_APPLICATION_CREDENTIALS=/secrets/service-account.json
ANTHROPIC_GOOGLE_CLOUD_PROJECT=my-project-id
ANTHROPIC_GOOGLE_CLOUD_WORKSPACE_ID=my-workspace-id
```

**Kept.** The first line points Application Default Credentials (ADC) at a service account key file. It is ADC's variable, used here because the SDK client has no credential variable of its own. The Java service calls `GoogleCloudBackend.fromEnv()`, which reads ADC and the project, location, workspace ID and base URL variables.

**Removed: `ANTHROPIC_API_KEY` and `ANTHROPIC_AUTH_TOKEN`.** The SDK client ignores both. This offering has no API keys, and the Claude Console can't create any for the Anthropic organization made during setup. The CLI is less forgiving, since it can use a key or token in place of the Google Cloud settings.

**Removed: `ANTHROPIC_PROFILE`.** A configuration profile named here or by `--profile` can displace the Google Cloud settings too, and `ant` stops if the profile doesn't exist. With several credentials set, it prints a note saying which one it uses.

**Removed: Anthropic's federation variables.** `ANTHROPIC_FEDERATION_RULE_ID`, `ANTHROPIC_ORGANIZATION_ID`, `ANTHROPIC_SERVICE_ACCOUNT_ID`, `ANTHROPIC_IDENTITY_TOKEN` and `ANTHROPIC_IDENTITY_TOKEN_FILE` all went together. The CLI can use them instead of the Google Cloud settings, and a partial set makes it stop with an error.

**Removed: `ANTHROPIC_BASE_URL`.** It redirects nothing for this offering. The SDK client ignores it, and `ant` sends these requests neither there nor to `--base-url`.